**`max_tokens` and `pause_turn` compared**

`max_tokens` and `pause_turn` are both `stop_reason` values in the Claude Messages API, and they need different follow-ups. `max_tokens` during tool use means that the response was cut off at the limit, so the request is retried with a higher `max_tokens` value. `pause_turn` can occur with server tools such as web search. For that one, the paused response is passed back as-is in a subsequent request, and the conversation continues.